**What was the International Rescue Committee actually trying to find out when it piloted Claude in Burkina Faso?**

Kristy Crabtree, the IRC's global lead of technology for programs, told Anthropic that the pilot was run as an experiment, starting from real-world constraints. It asked four questions. Could Claude efficiently generate high-quality visualizations of data taken from tally sheets in inconsistent formats? Would people trust those visualizations? Could they use them at sites with low or poor connectivity? Would they bring them into their decision-making about programs?

Crabtree said the IRC wasn't sure how any of these would turn out, because it was a pretty big change for people. By her account, really positive results appeared even in the early weeks, including results the IRC wasn't expecting.